**Releases before 3.0.0 on an exposed cluster or host**

Leave every certificate unrevoked and ask the Anthropic account team for the check when the tunnel to be checked runs a release older than 3.0.0. This comes up after a compromised Claude Enterprise MCP tunnel is archived, if a host or cluster might be exposed and the page displayed a **Beta token** or "Use connect tokens for this tunnel." Under those conditions, the response continues only after the check of each tunnel. A possibly compromised Owner account triggers that check too, once the account has been secured.